**Reaching sso.example.corp from Claude on Docker Compose**

Say the identity provider for a tunneled MCP server listens at `https://sso.example.corp:8443`, and the Claude Enterprise MCP tunnel runs on Docker Compose. First look for an address limited to the OAuth endpoints, because Claude and any process able to reach the proxy can get to all paths on a routed host and port. Then, on every host running the stack, map a name to the address and register that name. The mapping `auth: https://sso.example.corp:8443` goes under `routes` in `config/mcp-proxy.yaml`, and `- name: auth` goes under `servers` in `config/tunnel-client.yaml`.